**Starting a fresh project this week. A teammate's old notes say Claude Opus 4.7 is the latest Opus, so should I just put that in the config?**

Those notes are out of date. The current Opus model is Claude Opus 5.6. Claude Opus 4.7, released on April 16, 2026, is now a legacy model. Legacy does not mean gone: it remains available, and requests on the Claude API that use its model ID, `claude-opus-4-7`, are still served. The recommendation for developers on Claude Opus 4.7, though, is to consider migrating to Claude Opus 5.6, and there is a migration guide covering what changes between the two. For a new project, look at Claude Opus 5.6 first.